**Annotated record: one user, three dates, the same Cowork habits**

Mara runs most of her Cowork sessions in the cloud, meaning in Anthropic-managed environments instead of on her own machine. Her connector use is steady. The table shows illustrative `cowork_metrics` values from user activity in the Claude Enterprise Analytics API.

| Date | `connectors_used_count` | `distinct_connectors_used_count` |
| --- | --- | --- |
| November 3, 2026 | 1 | 0 |
| November 17, 2026 | 24 | 0 |
| December 16, 2026 | 23 | 3 |

**November 3.** Both values are close to nothing. `connectors_used_count` includes successful connector calls made in cloud sessions, but for dates before November 9, 2026, most of those calls are left out.

**November 17.** The call count has jumped although Mara changed nothing. The rise begins on November 9, and earlier dates are not restated. The pairing of 24 calls with zero distinct connectors is possible because the distinct count misses most cloud-session connector use for dates before December 14, 2026.

**December 16.** The distinct count now shows a value. It can rise on December 14 without any change in behavior, and the days before stay as they were.

An analyst should not compare call totals across November 9 or distinct-connector totals across December 14.

A caution applies to the newest row of any such table. If December 16 is the most recent available day, its `connectors_used_count` can be low until the next day's data arrives.

The two date boundaries apply equally to these fields in `chat_cowork_unified_metrics.sessions`, the object that holds session activity for Chat and Cowork unified.